`BrowserToolUseBlock` is a union type in the Claude Messages API made up of 31 tool use block types. Its members include `BrowserNavigateToolUseBlock` and the blocks for the `list_tabs`, `new_tab`, `switch_tab`, `close_tab`, `read_page`, `get_page_text`, `read_console` and `read_network` tools. The Messages API reference names three members in the definition and counts the remainder.

```
BrowserToolUseBlock = BrowserNavigateToolUseBlock or BrowserListTabsToolUseBlock or BrowserNewTabToolUseBlock or 28 more
```